A tool call that appears in a Claude chat after a question like "Can you find our conversation about [subject]?" shows that Claude is looking through the user's previous chats. The lookup runs on Retrieval-Augmented Generation (RAG), and an ordinary question about an earlier conversation is enough to prompt it. Users on Pro, Max, Ultra, Team, and Enterprise plans don't have to switch it on, since it starts enabled as soon as the rollout reaches their account. This behavior is Claude's chat search.